An agent that reorganizes a public library's catalog tags starts relabeling the wrong collection. The on-call developer's first move is to strip `roles/claude.user` from the service account that launched it. Minutes later, the agent is still working.

The agent is a Managed Agents session on Claude Models on Google Cloud (Anthropic managed), the Claude API operated by Anthropic through a Google Cloud project. Access there is checked when a session is created, not while it runs. Revoking the identity's role therefore leaves a running session untouched.

Stopping it takes these steps:

1. Send the session a `user.interrupt` event by itself, with no other event alongside it.
2. Wait until the session is `idle`.
3. Archive or delete the session, if it is no longer wanted.

Deployments follow the same creation-time check but are stopped in another way, by pausing or archiving them.